The README of pyright-lsp, the Python language server plugin for Claude Code, gives three ways to install Pyright. One is a global install through npm:

```bash
npm install -g pyright
```

Another uses pip:

```bash
pip install pyright
```

The third uses pipx, which the README labels "recommended for CLI tools":

```bash
pipx install pyright
```

These commands are alternatives to one another, so a single one of them is enough to install Pyright.